Each morning, Grace, a systems administrator at a law office, opens a browser tab to check whether a new version of the Claude app has appeared. Most days nothing has changed, and on busy days she forgets to look.

The Claude Desktop changelog has an RSS feed, and subscribing to it lets an administrator hear about each release when it comes out. Grace adds the feed to her reader and drops the daily check.

The feed is especially handy if her devices have `releaseChannel` set to `staggered`, the slower channel. Anthropic aims to move `staggered` every Thursday, usually to the release that the changelog dates to the Thursday before, so the feed gives her time to tell users. That weekly pattern is a guide, and Anthropic may choose another day or release.